**So I'm wiring up Claude Fable 5, and I see `claude-fable-5` in one place and `anthropic.claude-fable-5` in another. I'd like to understand the naming properly instead of copy-pasting strings. What should I read?**

Read "Model IDs and versioning" on Claude Platform, at https://platform.claude.com/docs/en/about-claude/models/model-ids-and-versions. It explains how model IDs work, along with aliases and pinned snapshots.

The difference you noticed comes from the platform. A model ID is the string that identifies a model, and Claude Fable 5's ID is `claude-fable-5` on the Claude API, Microsoft Foundry, Claude Platform on AWS and Claude Models on Google Cloud (both Google managed and Anthropic managed). Amazon Bedrock uses `anthropic.claude-fable-5`, and Amazon Bedrock (bedrock-runtime) uses `global.anthropic.claude-fable-5`.